**Worked example: interpreting one control from a Security posture response**

An administrator reads an organization's Security posture results through the Compliance API with this call:

```bash
curl --fail-with-body -sS \
  "https://api.anthropic.com/v1/compliance/organizations/91012d09-e48b-438e-a489-1bebfd8fa6f9/security_posture" \
  -H "x-api-key: $ANTHROPIC_COMPLIANCE_ACCESS_KEY" \
  -H "anthropic-version: 2026-10-21"
```

The URL has no query string and the `anthropic-version` header is set; a missing header or any query parameter would return 400. The reply contains `type` (`security_posture`), `organization_id`, `evaluated_at`, `comments_status`, which reports whether attestation comments were read, and the never-empty `controls` array. One entry reads:

```json
{
  "id": "oauth_conditional_access",
  "display_name": "OAuth conditional access on connected SaaS",
  "section": "connectors_integrations",
  "setting_name": null,
  "status": "not_attested",
  "rating": "not_attested",
  "current_value": null,
  "desired_state": "Completed",
  "attestation": {
    "state": "review_due",
    "attested_at": "2026-11-02T09:30:00.008771Z",
    "comment": null,
    "attested_by": {
      "type": "user_actor",
      "user_id": "user_01AbCdEfGhJkLmNpQrStUvWx"
    }
  }
}
```

The control belongs to `connectors_integrations`, one of 10 section values alongside `identity_access`, `data_privacy`, `capabilities`, `chats_desktop_mdm`, `cowork_admin_console`, `cowork_desktop_mdm`, `claude_code_admin_console`, `claude_code_managed_settings` and `healthy_adoption`. New values can appear, and code should treat each unknown one as a separate section.

An `attestation` object is present even though the status is `not_attested`. The response shows an attestation also while it is not in effect, and here its `state` is `review_due`. Presence alone therefore does not mean the attestation counts. The opposite inference fails as well: a `null` attestation does not establish that nobody attested, since the field is `null` for `descriptive`, `not_applicable` and `not_evaluated` statuses and in other cases.